The `cache_control` argument of `client.messages.create` in the Anthropic Python SDK enables automatic prompt caching when passed at the top level, next to `model` and `max_tokens`. The system applies the cache breakpoint to the last cacheable block. This request to Claude Opus 5.6 ends by printing the response's usage as JSON. Amazon Bedrock (`bedrock-runtime`) does not accept the top-level form.

```python
client = anthropic.Anthropic()

response = client.messages.create(
    model="claude-opus-5-6",
    max_tokens=1024,
    cache_control={"type": "ephemeral"},
    system="You are a helpful assistant that remembers our conversation.",
    messages=[{"role": "user", "content": "My name is Alex. I work on machine learning."}],
)
print(response.usage.model_dump_json())
```